**I'm new to building decks and I keep second-guessing my charts. Is there a checklist somewhere for telling when a visual is too small?**

There is a short one in the formatting standards of the Pitch Agent plugin's pitch-deck skill, in Anthropic's anthropics/financial-services repository. It lists four indicators of an undersized visual, all of them things to avoid. The chart occupies only a small fraction of the available space. Its text labels cannot be read. Large empty areas surround the visual. Or the visual simply appears as a "thumbnail". A slide showing any of these signs has a visual that needs enlarging.